A ticketing company maintains live-reply widgets in four backends: Java, Go, TypeScript and PHP. An architect estimating the work wants to know whether piecing streamed text together costs the same in each language.

It differs by SDK. For Claude Managed Agents (beta), every SDK that supports event deltas, the live text previews, includes an accumulator helper, and every helper handles the content-block `index` bookkeeping. The split is over who tracks which event a preview belongs to.

| SDK | Handles `index` | Keys previews by event `id` |
| --- | --- | --- |
| Go, C# | Yes (`Index`) | Yes (`ID`) |
| Java, Ruby | Yes | Yes |
| Python, TypeScript, PHP | Yes | No, the application keeps the map |

The Java and Go backends can lean on the helper for both jobs. The TypeScript and PHP backends each keep a map by event `id` and fold every delta into the matching entry.